**Checking loan arithmetic done with Claude**

Marta runs a small furniture workshop and is weighing a loan for a new CNC router. She has been working out repayments on scrap paper and keeps getting different totals. She wonders whether she can type the formula and her figures into a chat with Claude instead.

She can. Claude is able to process mathematical equations and carry out calculations, so she can give it the repayment formula, the principal, the rate and the term, and ask for the result.

Her purchase decision depends on that number, which makes it a mission-critical calculation. Results of complex or mission-critical calculations from Claude should be verified, either with specialized mathematical software or by manual methods. Before signing, Marta should therefore recompute the repayment in dedicated math software or work it through by hand, then compare that figure with Claude's answer.